To see turn by turn what Claude did around an Office crash or hang, failed steps included, an admin can look at trace data. If a user reports that Word stopped responding at a certain time during a Claude for M365 request, the admin searches for traces from that time. Those traces can be held by a custom OpenTelemetry collector, where one has been configured for Claude for M365.